A business-school student named Tomás notices that companies bought outright in his sample fetched more per dollar of earnings than similar companies trading on the stock market, and he suspects a spreadsheet error. The gap is expected. According to the valuation-methodologies reference of the initiating-coverage skill, in the equity-research plugin of Anthropic's anthropics/financial-services repository, precedent transaction multiples are typically higher than trading comps multiples because they include a control premium.

Precedent multiples come from prices paid in M&A deals, while trading comps multiples come from how similar companies are valued in public markets. The reference defines the control premium as the offer price minus the unaffected price, divided by the unaffected price, where the unaffected price is the target's stock price 1-2 days before announcement. Its illustration sets a 13.0x precedent EV/EBITDA multiple beside an 11.0x trading multiple. The word is "typically", so Tomás should not treat it as universal.